# The lockfile in the road trip planner's life cycle

In the road trip planner quickstart (`managed-agents/roadtrip-planner` in `anthropics/claude-quickstarts`), `claude-lock.json` records the IDs of four Claude Managed Agents resources: an environment, a vault, a planner agent and a reviewer agent. `ant apply` writes the file when `./agents/setup.sh` runs, and both setup and teardown depend on it.

The lockfile can fall out of step with the workspace. If one of its resources is changed, archived, or deleted in the Console, setup prints `refusing to apply`, with a plan stating which resource and why. Running `ant apply --force agents environments vaults` either overwrites the Console edit or creates a replacement, and setup is then run again.

A different conflict involves an environment that is already in the workspace. Since environment names are unique per workspace, an existing `quickstart-roadtrip-planner-env` makes setup stop with a 409, and `ant apply` can't adopt it. The ways out are a new `name` in `environments/roadtrip-planner.yaml` followed by a re-run, or archiving the old environment in the Console beforehand.

Removal is handled by `./agents/teardown.sh`. It archives the sessions, both agents, the vault with its credentials and the environment, then deletes `claude-lock.json`, after which `./agents/setup.sh` provisions a fresh copy. A session still running is interrupted, given up to 20 seconds to go idle, and archived.

Re-running teardown is safe. An entry survives in the lockfile only as long as archiving it keeps failing. The planner's entry is also retained when a session refuses to archive, because listing by the planner's ID is how a later run locates that session.